**An error for a YAML file that was ignored a moment ago**

A CI configuration file in YAML sits quietly in your project while `ant apply` (`ant` CLI 1.30.0 or later) walks the directory, because files matching no kind rule are skipped. Kind rules look at a top-level `type`, the containing directory, and the file name. Put that same file on the command line and the run reports an error, as it would for JSON. A Markdown file in that position becomes a Claude API agent instead. The difference comes from naming the file explicitly as an argument.